A freelancer inherits a grant-writing app whose users complain of long silences while Claude passes a full proposal to a `save_draft` tool. Setting `eager_input_streaming: true` on the tool would address that, because it turns off the Claude API's buffering of tool input and lets fragments stream immediately. But the client is configured with a custom `base_url`, and nobody remembers what answers at that address.

The safe default here is to leave the field off. A custom `base_url` may lead to a proxy or gateway, and any such layer may reject `eager_input_streaming`.

The freelancer first asks the app's owner what the address points to. Only once the upstream is confirmed to be the real API does the field go on, together with validation of the parsed input against the tool's schema, since unbuffered input can be truncated or invalid JSON.